# Choosing a Claude Code OpenTelemetry event for plugins, compaction, subagents or surveys

Claude Code exports events through the OpenTelemetry (OTel) logs/events protocol once telemetry is enabled. Four of those events answer four different operational questions.

**How is a marketplace plugin behaving?** Watch `claude_code.hook_plugin_metrics`, whose `event.name` is `"hook_plugin_metrics"`. Claude Code logs it when a hook from an official-marketplace plugin emits per-invocation metrics, so finding rates, costs and durations become visible in your own observability stack.

**How often do conversations get compacted, and does it work?** Use `claude_code.compaction` (`event.name` `"compaction"`), written when conversation compaction completes. Its `trigger` is `"auto"` or `"manual"` and its `success` is `"true"` or `"false"`. It also reports `duration_ms`, approximate token counts on either side of the operation in `pre_tokens` and `post_tokens`, and an `error` message when compaction failed.

**Which subagent types make the most tool calls or run longest?** Choose `claude_code.subagent_completed` (`event.name` `"subagent_completed"`). It appears when a subagent finishes and returns its result to the conversation that launched it. Do not pick it for token or cost totals, because its `total_tokens` describes only the subagent's final request.

**Are session quality surveys being seen and answered?** Read `claude_code.feedback_survey` (`event.name` `"feedback_survey"`), logged whenever a survey is shown or answered. The lifecycle step is in `event_type`, for example `"appeared"`, `"responded"` or `"transcript_prompt_appeared"`, and a unique `appearance_id` ties together the events of a single survey instance.

All four share one envelope. Each carries the standard attributes, an `event.name`, an `event.timestamp` in ISO 8601 format, and `event.sequence`, a counter kept per process that puts events in order.